With a stolen authorization code, an attacker can end up holding an access token that no user consented to. In the Model Context Protocol (MCP), this threat applies to MCP servers that act as go-betweens for third-party APIs, since attackers can take advantage of that role. Version 2026-07-28 of the MCP authorization specification calls this the confused deputy problem.